The match field is the last blank left for someone connecting a vineyard's harvest-log summarizer to the Claude API. They aren't sure whether to type the service's whole identity or shorten it with a star in case something shifts later.

One question settles it: does part of the ID actually change? With Workload Identity Federation and Idira Secure Workload Access (SWA), a federation rule's `subject_prefix` is compared with the SPIFFE ID in the workload's JWT-SVID, the short-lived token that SWA issues. A `*` is appropriate only if part of that ID changes. Otherwise, the full ID keeps the rule as narrow as possible.

SWA's default Kubernetes template is `spiffe://<trust-domain>/<node-group>/ns/<namespace>/sa/<service-account>`. This summarizer always runs with the same four values, so it gets no wildcard:

```json
"subject_prefix": "spiffe://prod.example.com/k8s-nodegroup/ns/harvest/sa/log-summarizer"
```